Two lines of text in a .docx file built with the `docx` library need two Paragraph elements, each holding its words as a `TextRun` in `children` rather than as a text property on the Paragraph:

```javascript
// Wrong
new TextRun("Line 1\nLine 2")
// Correct
new Paragraph({ children: [new TextRun("Line 1")] }), new Paragraph({ children: [new TextRun("Line 2")] })
```

For a professional look and clear visual hierarchy, custom styles are paired with a document-wide default font, preferably Arial, set at `styles.default.document.run.font`. These instructions come from the DOCX Library Tutorial (`docx-js.md`) in Anthropic's resume-generator demo, part of the claude-agent-sdk-demos repository.